A parser for Claude's Messages API responses shouldn't hard-code an index for the answer text. Zero, one or multiple consecutive blocks may precede the `text` and `tool_use` blocks, and with server tools, additional ones may turn up after a tool result in that response. Any one of them contains reasoning or a single progress update. These variable entries in `content` are thinking blocks.